# Design note: two kinds of waiting in a product built on Claude web search

Our product uses the web search tool, which lets Claude retrieve live web content, in two paths: an interactive chat on the streaming Messages API and a nightly report on the Message Batches API. Each path waits for a different reason.

**Chat path.** Streaming does not hide the search. Its events are part of the stream, which stops for as long as the search is running. The interface maps events to states:

1. A `content_block_start` event whose block has type `server_tool_use` and `"name": "web_search"` switches the display to "searching". We store the block's `id`.
2. The query arrives through `content_block_delta` events with an `input_json_delta`, and we collect it from `partial_json`.
3. The pause follows, and the indicator stays visible.
4. A `content_block_start` event with a `web_search_tool_result` block ends the wait. Its `tool_use_id` matches the stored `id`.
5. The cited answer streams in and replaces the indicator.

**Nightly path.** Here the delay can come from throttling. The Message Batches API limits web search requests for each organization to protect shared capacity, and a large batch with many searches might need more time to finish. We therefore start report assembly when the batch is complete, with no assumed duration.

**Capacity.** The organization's web search rate limit appears in the Claude Console on the Rate limits page (https://platform.claude.com/spending/rate-limits). We check it before enlarging the nightly batch. If the planned volume outgrows it, that page is also where we contact sales for an increase.